A freelance presentation designer works for several clients and has loaded each client's brand folder into Claude Desktop on third-party (3P) as a design system, the set of brand files that Claude follows when it makes designs and decks. One client has changed its logo, another contract has ended, and a third now accounts for most of his work.

All three chores are handled in **Settings > Design systems**, through the **⋯** menu on the row of each design system that he added from a folder:

- **Update** refreshes the design system; he chooses the folder again to bring in the new logo.
- **Set as your default** makes the busy client's brand the one Claude uses unless he requests another.
- **Remove** takes the finished client's entry off the list.

Updating and removing aren't possible for design systems that an organization's admin supplies.